A new site reliability hire, Aisha, sees her team's alerts arriving in one long-running Slack room, and also a scatter of rooms created for single outages. She wants to know which of them need preparation before @Claude can help.

Anthropic's claude-tag-oncall plugin distinguishes two kinds of Slack channel. An oncall or monitoring channel is a team's standing channel, where its alerts land and the rotation talks day to day. A workspace usually has several of these, one per team or rotation. An incident channel is short-lived and opened per incident, or it is a shared alerts feed, and nothing is set up there by hand.

For Aisha, that means setup (`oncall-init`) belongs in the long-running room. The outage rooms pick up the team's saved context through `incident-init` when Claude lands in them.